**Q: What's the bar for calling a latency win real when hill-climbing a Claude app's eval? One pass each, run from whichever machine is free?**

One pass from a changing machine is not enough. A latency delta, the measured difference between two configurations, has to clear four noise rules:

- Interleave the configurations instead of running all of one and then all of the other.
- Run three full passes for the configuration you keep, and three for the baseline it is compared with.
- Keep the measuring client and path fixed, which rules out switching machines between runs.
- Report "can't tell" when the data can't separate the configurations.

An inconclusive result should be written down as inconclusive, without picking a winner from it.